**Validation error: `model_does_not_support_mid_conversation_system`**

`model_does_not_support_mid_conversation_system` is how the Claude Managed Agents (beta) API turns down a `system.message` event, the event that appends system-level context to a session. The cause is the agent's primary model, which lacks support for mid-conversation system injection. Models used by subagents play no part in the decision. They go unchecked because a `system.message` lands on the session's primary thread and on no other thread.